Marisol designs the booking screens for a small yoga studio's website, and she wants to know whether people with disabilities can use her new layout before a developer builds it. The accessibility-review skill handles this job. It belongs to the Design plugin in Anthropic's knowledge-work-plugins GitHub repository, in the file design/skills/accessibility-review/SKILL.md, and it audits a design or page against WCAG 2.1 AA, an accessibility standard.

She can install the plugin with two commands:

```bash
claude plugin marketplace add anthropics/knowledge-work-plugins
claude plugin install design@knowledge-work-plugins
```

The skill is then invoked in this form:

```
/accessibility-review $ARGUMENTS
```

The argument can be a Figma URL, a URL or a description. Marisol's mockups live in Figma, so she passes that link. A colleague with a live page would pass its address, and someone with neither could describe the design in words.